The Zoom Video SDK Unity wrapper should be treated as a "potentially partial feature surface" compared with the native SDKs, advises the Unity versioning and compatibility reference in the partner-built Zoom plugin (anthropics/knowledge-work-plugins repository). In other words, the wrapper may not expose everything that the native SDKs do. The reference pairs this caution with a practical step: before implementation, validate each API or event to be used against the wrapper's reference docs.